A startup founder deploys a finance chatbot to a serverless host, and long answers get cut off partway through. The likely cause is turn length. In the CopilotKit finance assistant quickstart from Anthropic's claude-quickstarts repository, a single agent turn can run for minutes, because the agent runs bash and web searches in its workspace while the reply streams over SSE (server-sent events). The quickstart's server caps each turn at 5 minutes.

On serverless platforms, the fix is to raise the function's max duration. Some platforms are unsuitable for the server altogether: those that buffer responses or cap requests at a few seconds can host the static frontend in `web/dist`, but not the runtime. If the founder's host is one of them, the server belongs on another Node host.